A stamp collector's cataloguing app already chats with Claude through the Python SDK. Wanting to add pictures of stamps, its developer goes hunting for a separate picture-analysis method on the client.

Vision, Claude's handling of images, uses the regular `client.messages.create` call of the Claude API. The user message's `content` is written as a list of content blocks, and the picture is one of them: a block with `"type": "image"` and a `source` object that supplies the image.

```python
import anthropic

client = anthropic.Anthropic()
response = client.messages.create(
    model="claude-opus-5-6",
    max_tokens=16000,
    messages=[{
        "role": "user",
        "content": [
            {"type": "image",
             "source": {"type": "url", "url": "https://example.com/image.png"}},
            {"type": "text", "text": "Describe this stamp"}
        ]
    }]
)
for block in response.content:
    if block.type == "text":
        print(block.text)
```

The `source` can also carry base64 data for a local file. The reply is a list of blocks, so the code checks `.type` before reading `.text`.